**The life of a finding in the Claude for Healthcare fraud-detection skill**

This sequence follows one finding through the fraud-detection skill of Anthropic's experimental Claude for Healthcare plugin. The pipeline reads claims from `corpus.duckdb` and has three stages: Detect, Adjudicate and Synthesize.

**First, a detector raises it.** In Detect, a deterministic rule flags claims, and the finding is given the id of the reference row behind it.

**Second, it meets the citation gate.** The finding survives only if it can cite its source row from NCCI (coding edits), PFS (fee schedule), LCD (local coverage determination) or LEIE (exclusion list) data. Otherwise the gate removes it before it ever reaches the model. The skill's README says that every dollar traces to a deterministic source row.

**Third, a gray-area finding is judged.** Adjudicate applies an LLM judge finding by finding, and the README states that each adjudication cites the policy text it relied on. The stage can dismiss the finding or downgrade it. Adding a finding or altering a dollar amount is outside its power, and a dollar audit holds post-adjudication exposure at or below the tier-1 (deterministic) floor in every case.

**Fourth, wider patterns are sought.** Synthesize composes provider narratives and puts forward adversarially verified novel leads, including ownership rings, referral loops and patterns across detectors.

**Last, it reaches an investigator.** The pipeline ends in a dashboard, referral packets and xlsx files. The provider's `packet-<npi>.html` and `.xlsx` show exposure dollars, the scheme narrative, the exact triggering row, the implicated claim lines and the adjudicator's reasoning. They also quote policy verbatim from MLN1783722, the NCCI Policy Manual, or the governing LCD or state-manual paragraph. The packet is an indicator for review, not a determination of fraud.